# Four timelines that end in `each tool_use must have a single result`

The Claude Messages API lets an async tool call collect several results, but a response from Claude has to separate any two of them in `messages`. In these timelines for a `crawl_site` tool, "running" means `status: "running"`, a progress update is a running result sent after the first one, and "final" means a result that ends the call. Each timeline returns the 400 error, and the older of the two adjacent results determines the repair.

**Timeline 1**

```text
Claude calls crawl_site → first running result → final result
```

The crawl ended before Claude responded. Send the final result alone in place of both.

**Timeline 2**

```text
Claude calls crawl_site → first running result → running result
```

The first running result stays. Take out the newer one and send its output after Claude's next response.

**Timeline 3**

```text
… Claude responds → update "40 pages" → update "80 pages"
```

The older result is a progress update, so replace the pair with one block. It contains both outputs and takes its `status` from the newer result.

**Timeline 4**

```text
… Claude responds → final result → another result
```

Drop the newer result, because a call accepts nothing after its final result.

Results can become adjacent even when your code sent them in separate requests. Suppose Claude's response after "40 pages" was empty, or `max_tokens` cut it off, and the application left it out of the history. The two updates now have nothing between them, and timeline 3 applies.